# Timeline: a signed cloud request that fails once

This walkthrough follows one non-streaming call made with the Anthropic PHP SDK to Claude on a cloud platform that requires signed requests. The client has one middleware, meaning application code that receives each HTTP request plus a `$next` closure that sends it. This middleware adds a header and logs response bodies.

1. **Attempt one begins.** The SDK's retry loop invokes the middleware, which adds its header and calls `$next`.
2. **Signing happens.** Inside the innermost `$next`, the SDK refreshes access tokens and signs or authorizes the request. The header was added earlier, so the signature is computed on the changed request and stays valid.
3. **A 5xx response arrives.** `$next` returns it as an ordinary response. No typed exception is raised yet, since the SDK waits for the entire chain to return.
4. **The logger reads the body.** It now has to rewind the body or return `$response->withBody(...)` with a new one so the SDK can still decode it. Had the call been streaming, the body would have to stay unread, because it can't be rewound.
5. **Attempt two begins.** Middleware sits inside the retry loop, so it executes again, and its new `$next` call triggers fresh signing. Both attempts, and any other middleware, share a single `Anthropic\RequestOptions` object, which nothing in the chain should modify.

Suppose the logger itself throws at step 4. An ordinary exception reaches the calling code exactly as thrown. Only two types differ: a PSR-18 `ClientExceptionInterface` counts as a connection error and appears as `APIConnectionException`, and `Anthropic\Core\Exceptions\RetryableException` makes the SDK retry while retries remain.